Rather than retype her retail chain's team lists into Claude, Mei wants to reuse the groups that she maintains in Okta. Her Claude Enterprise organization has SCIM directory sync configured, so group sync can bring them in from the identity provider (IdP).

1. Go to Organization settings > Groups.
2. In the SCIM sync section, click "Check for updates."
3. When prompted to sync Groups, Members, or Both, select Groups only.

The third step deserves care, because syncing Members can affect provisioning and member access. Once the sync finishes, the IdP groups appear in the list as SCIM-sourced groups, and Mei assigns them to custom roles just like manually created groups.

SCIM-synced groups aren't supported in organizations that use Invite only or JIT provisioning. Those organizations can use only manually created groups for role-based permissions.